# Code review: one handler for every 403

A teammate submitted this TypeScript for an app that uses linked billing (beta, Claude Platform OAuth) to charge Claude API requests on `/v1/messages` to customers. It runs when the Anthropic SDK throws `PermissionDeniedError`, the class for a `403`. The two helper functions are the app's own.

```typescript
function on403(err: { errorCode?: string }) {
  if (err.errorCode === "user_profile_not_billable") {
    return promptCustomerToRelink();
  }
  if (err.errorCode === "linked_billing_required") {
    return resendBilledToSelf(); // sets bill_to: "self"
  }
}
```

**Comment 1: the relink prompt is premature.** `user_profile_not_billable` has four causes, to be examined in sequence: the request's credential, operator-only authentication being off, the customer's organization, and something visible only to Anthropic. A fresh link to the same organization can fix only the second. Consider a customer billed through a cloud marketplace. Some of these can complete the link, yet billing requires an organization that pays Anthropic directly, so every request fails again after relinking. Our code can't read that status, so someone has to ask the customer how they pay for Claude API usage. Log the whole `error.message` and the `request-id` header, and route the case to a person.

**Comment 2: the fallback can't succeed.** `linked_billing_required` means Anthropic has limited our organization to billing customers. Paying ourselves with `bill_to: "self"` is exactly what we can't do. The request must go out with `bill_to: "user_profile"` in `billing_policy`, or with the customer's access token.

**Comment 3: check which profile is billed.** If the request already bills a profile, see whether that profile is linked to the organization that owns our app. That arrangement works only while the app's status is **Testing**, and the fix is to bill a customer's profile.

Requesting changes: drop both automatic actions.